An operator may enable a strict option while a compat or legacy option sends execution down a path that never runs the strict check; that pairing is called a fallback downgrade. Debug, test or maintenance options can likewise weaken enforcement once they are set together with normal serving options, a pattern named mode crossover. Both terms come from the pattern list of the Configuration Interaction Audit, stage 3 of the Claude Security plugin's attack-surface-analysis skill.